Two engineers on a sports-statistics chatbot disagree about an internal note saying that Anthropic keeps nothing after a reply comes back. One thinks it describes the bucket-based setup they are now considering. The other recalls an arrangement that did not scan across many requests.

The second engineer is describing Legacy ZDR on Claude Platform. Legacy ZDR is Zero Data Retention (ZDR) with real-time safeguards but without automated safety monitoring, the automated systems that look for patterns of misuse across many requests. Under Legacy ZDR, Anthropic doesn't store prompts or responses after the API response is returned, except where needed to comply with law or combat misuse. The note should carry that exception.

The bucket-based setup is Enterprise Frontier Safeguards (EFS), in beta. EFS is also ZDR, but it includes automated safety monitoring, which analyzes data stored in the customer's cloud account.